**If I delete the `organization` installation setting for a Plugin with the Claude Plugins API, that wipes the settings I made for each RBAC Group too, right?**

It doesn't. Calling Remove Plugin Installation Setting with `organization` as the target removes only the organization-wide setting of that organization-owned Plugin:

```
DELETE /v1/organizations/plugins/{plugin_id}/installation_settings/organization
```

The Plugin then returns to the default installation setting of its marketplace, and every setting held by an RBAC Group stays where it was. To clear a group's setting as well, send a separate request with the group's ID (prefixed `rbac_group_`) as the target, and send those requests one at a time for the same Plugin. The Plugins API is available only to Claude Enterprise organizations, excluding those with HIPAA readiness enabled.